A garden centre keeps its plant-care sheets in one folder on a shop server, and Claude is allowed to rewrite them. The developer's worry is everything else on that disk: price lists, scripts, system files.

The Claude API text editor tool (`text_editor_20250728`) suits the editing, and it runs in the developer's own code. Each `path` in a request is untrusted model output, so the handler picks one fixed project root and confines every file operation to it. The check comes before any command runs: resolve the path to its canonical form, confirm that the result is still inside the root, and refuse the request otherwise. In Python:

```python
from pathlib import Path

root = Path("/srv/care-sheets").resolve()

def safe_path(raw):
    target = (root / raw).resolve()
    if not target.is_relative_to(root):
        raise ValueError("path is outside the project root")
    return target
```

Reads, writes and edits then use `target`.